During a televised quiz show, a companion app sends a wave of requests to Claude at every commercial break. The developer suspects that some of these waves get rejected, and has been stitching together server logs in a spreadsheet to line up the failures with the broadcast schedule.

The Usage page in the Claude Console gained what this analysis needed on May 22, 2025. Anthropic added minute-level and hour-level granularity to the page, along with 429 error rates. A 429 is the API's `rate_limit_error`. The hour view could show which evening slot carried the load, and the minute view could isolate a single commercial break, with the 429 error rate on the same page. On September 5, 2025, the Usage page also gained rate limit charts for monitoring rate limit usage and caching rates over time.